A freelancer's stack runs in a remote homespace, while her browser is on her devbox. She needs a small certificate file to get from one to the other.

The README of Anthropic's mcp-tunnels plugin says the simplest path for the tunnel's CA certificate is to print it and paste it into the Claude Console's certificate field:

```bash
cat <deployment-dir>/data/ca.crt   # default: ~/mcp-tunnel/data/ca.crt
```

To copy it as a file, she runs `scp` from whichever machine can SSH to the other, since the README notes that `scp` can't relay between two remotes. If she has run `coder config-ssh`, the homespace's host is `coder.<workspace>`, so she pulls from her devbox:

```bash
scp coder.<workspace>:<deployment-dir>/data/ca.crt .
```

If the host can reach the devbox, she can push instead:

```bash
scp <deployment-dir>/data/ca.crt <user>@<devbox-host>:~/
```

Only `ca.crt` moves, never `data/ca.key` or `data/tls.key`.